Reviewing a colleague's change to the team's Claude Code settings, an IT administrator finds the keys `additionalMarketplaces` and `allowedMarketplaces`. Her own notes use different names for the plugin marketplace settings, and she is about to reject the change as a typo.

Both spellings are valid on recent versions. Claude Code 2.1.232 (August 13, 2026) began accepting two friendlier aliases:

- `additionalMarketplaces` is an alias for `extraKnownMarketplaces`.
- `allowedMarketplaces` is an alias for `strictKnownMarketplaces`.

An alias is a second name for the same setting, so her colleague's file configures the settings she already knows. Because the aliases arrived in 2.1.232, she should confirm with `claude --version` that the team's installations are at least that new before approving the shorter names.